**Who can be billed before a customer links through this app?**

Only you can, with `bill_to: "self"`. In linked billing (a Claude Platform OAuth beta), a customer's Claude organization pays for an app's Claude API requests once the customer has linked through that particular app. An approval given through a different app of yours doesn't count, even when it's your own separate test app and the user profile is the same. To confirm that this is the situation, read the connection status for the app you're using: a customer with no link through it shows `not_connected`.